Standalone Claude Design (claude.ai/design) keeps original projects until it closes on December 14, 2026, with those already moved to Claude held as read-only. Anything left there is deleted some time after the close, per Anthropic's data retention practices. Work worth keeping should be moved to Claude or downloaded before December 14.